The design department at a bicycle manufacturer keeps running out of Claude allowance, so a developer sets out to script one change that lifts the baseline for the whole department. He searches for a call that targets a group and finds nothing to write to.

The Spend Limits API, available to Claude Enterprise organizations only, writes just one kind of value: the per-user override, a cap attached to a single member. Defaults for a group, a seat tier or the entire organization are configured in claude.ai Organization settings, and that is where the department's baseline has to change.

His script still has a use for exceptions. If one designer needs more than the department gets, `POST /v1/organizations/spend_limits` sets that person's override, using an Enterprise Admin API key with the `write:spend_limits` scope.